**`ANTHROPIC_API_KEY`, `ANTHROPIC_AUTH_TOKEN` and `apiKeyHelper` under forced login**

`ANTHROPIC_API_KEY`, `ANTHROPIC_AUTH_TOKEN` and `apiKeyHelper` let a Claude Code session authenticate without a login credential. When `forceLoginMethod` or `forceLoginOrgUUID` is set, Claude Code blocks such sessions at startup. Under `forceLoginOrgUUID`, organization membership cannot be verified for an environment credential, and the refusal holds even if managed settings supply the credential. Under `forceLoginMethod`, the credential would stand in for the required sign-in. After deploying `forceLoginOrgUUID` for a Claude Console organization, remove these credentials and have developers run `/login`, which creates a saved API key.